Part 2B, the Board & Secretary module of the cold-start-interview skill in Anthropic's claude-for-legal corporate-legal plugin, takes about 3–4 minutes if active and writes to `## Board & Secretary` in the plugin config. It asks about the user's formal role, the board's size and composition, its committees, the tool used for board materials (such as Boardvantage, Diligent or BoardEffect), and the meeting schedule. It also covers minutes practice, the use of written consents and limits on them, and the annual governance cycle: director elections, auditor ratification, equity plan approvals, say-on-pay if public, and board self-assessment.